**Q: I think shared state is the multi-agent pattern with nobody in charge. Is that correct, and how does it compare with agent teams or a message bus?**

Correct. In Anthropic's article "Building multi-agent systems: When and how to use them," shared state has agents read and write a shared store directly, with no central coordinator. It suits collaborative work where agents build on each other's findings. Agent teams do have a coordinator, which assigns work to teammates that persist across assignments, and the pattern fits parallel, independent, long-running subtasks. With a message bus, agents publish and subscribe through a router, which suits event-driven pipelines with a growing set of agents.